**I'm the Primary Owner of our Claude Team organization. Members can export their chats, but my own settings have no export button. Bug?**

That's the intended behavior. On Claude Team and Enterprise plans, Primary Owners don't see the "Export data" button in their personal settings. Your route is Organization settings > Data and privacy, where you export the whole organization's data.

Members follow a different path. After an Owner or Primary Owner turns on "Allow members to export their own data", they use Settings > Privacy on the web app or Claude Desktop to export their own chats, which explains why they have a button that you lack.